**Accounting for a whole resumed turn in the Claude SDK**

A turn that pauses and resumes is made of several requests. When the SDK does the resuming automatically under the Resumable Messages beta, it reports the turn's combined figure in `usage`. That figure is complete as long as a single model served the turn. To account for every model when several were involved, read `usage.iterations`, because the top-level `usage` then reflects just the model that came last.